`/.well-known/oauth-authorization-server` serves an authorization server's discovery metadata. When backend OAuth calls are routed through an MCP tunnel on Claude Platform (research preview), its response should point `authorization_endpoint` at your existing allowlisted hostname and everything else at the tunnel:

```json
{
  "issuer": "https://auth.<tunnel-domain>",
  "authorization_endpoint": "https://<your-allowlisted-host>/authorize",
  "token_endpoint": "https://auth.<tunnel-domain>/token",
  "registration_endpoint": "https://auth.<tunnel-domain>/register",
  "code_challenge_methods_supported": ["S256"]
}
```

This arrangement is called split-endpoint discovery metadata.